**Q: We're planning AI training for our own developers and I keep wondering whether big central sessions are worth it. What did Stripe try, and what worked best?**

Stripe's developer infrastructure team used several channels to teach engineers to give AI assistants context, according to Anthropic's customer case study on Stripe's Claude Code rollout. These were engineering all-hands presentations, dedicated training sessions, and "hint buttons" placed strategically throughout internal tools. Of the approaches, local examples proved more effective than centralized training. When a team discovered prompts that worked well for its specific codebase, it shared those patterns within its own group, which the case study describes as organic knowledge transfer. That result describes Stripe's own experience.